The operations lead at a call-center software maker wants a switch of her own that shuts off access to stored conversation records. Her product serves Claude to retail brands from a Google Cloud project.

Enterprise Frontier Safeguards (EFS), in beta (Preview on Google Cloud), stores records, meaning encrypted copies of prompts and responses, in the platform's own Cloud Storage bucket. A platform can optionally create its own encryption key in Cloud KMS and register it with Anthropic. Disabling that key cuts off access to the encrypted records, which gives her the switch she wants.

The switch has a cost: disabling the key also stops end customers' requests, so the retail brands would lose their Claude service through EFS. A platform that doesn't want its own key can skip creating one and leave the customer-managed encryption key (CMEK) settings out when it saves its buckets.